**Restricted network egress and Cowork monitoring**

An organization that restricts network egress, and whose sessions run in the Cowork VM, might expect to allowlist its OpenTelemetry collector by hand before monitoring events can leave. Cowork handles that step by putting the collector's hostname on the session's allowlist itself. An administrator setting up monitoring on a Team or Enterprise plan can skip **Additional allowed domains**, the field found in **Organization settings > Capabilities**.